Per-person identification at a model gateway rules out one of the token suppliers on a self-hosted Claude Managed Agents server. A Microsoft Entra ID token from `supplier: azure` carries only the server's Azure identity, so the gateway can't see an individual in it. What the gateway needs is a supplier that knows who created the session. That supplier is `oauth_exchange`: its assertion callback, an HTTP endpoint you build, receives the session's creator in the `principal` field of each request. Set `inference.credentials.supplier` to `oauth_exchange` for such a gateway.